**Q: Stop reason is `tool_use`, but the first item in `message.content` is text. Where's the tool call?**

Look further down the list, and find it by type. A Claude API response's `content` is a list of blocks, and the tool call need not come first. In the output of the Claude Cookbook recipe "Using a calculator tool with Claude" (April 3, 2024; Python SDK, model set to `claude-opus-4-1`), the response to "What is 15910385 divided by 193053?" held two blocks: a `text` block first, then a `tool_use` block. The recipe's code selects the call by its type:

```python
tool_use = next(block for block in message.content if block.type == "tool_use")
tool_name = tool_use.name
tool_input = tool_use.input
```

Taking the first block of that response would have returned the text.